**Machine policy for a Claude Console sign-in limit**

Machine policy (`HKLM`) on Windows, or a machine profile on macOS, is the way to deliver a Claude Desktop profile that sets `enforceConsoleSignInOrgList`, the key that makes version 5.11492.0 or later refuse Claude Console organizations missing from `forceLoginOrgUUID`. Deliver the whole profile at that level. Windows user policy (`HKCU`) is the wrong place for it, because any user who can write user policy can lift a limit that arrives there.